**The `client.beta.sessions.events` namespace at a glance (Anthropic Ruby SDK)**

`client.beta.sessions.events` groups the event methods of Claude Managed Agents (beta). Three of them cover live, past and outgoing events, and each takes the session ID as its first argument.

| Method | Job |
|---|---|
| `stream_events` | Opens the live server-sent events (SSE) stream |
| `list` | Returns past events, paged with `auto_paging_each` |
| `send_` | Posts events to the session |

The underscore on `send_` keeps the method from shadowing Ruby's `Kernel#send`.

```ruby
client.beta.sessions.events.list(session.id).auto_paging_each do |event|
  puts "#{event.type}: #{event.id}"
end
```